`ant beta:sessions connect --web` (ant CLI 1.32.0 or later) keeps your credentials inside the CLI. The browser page for the Claude Managed Agents session sends requests only to the local `ant` process, and that process makes the API requests. The local server accepts no connections from other machines. If the machine running the CLI has no browser, drop `--web` and use the terminal view.